When a project has no `.claude/my-plugin.local.md`, a Claude Code plugin still needs values to work with. A script can test for the missing file, whose path is held in `STATE_FILE`, and fall back to built-in settings:

```bash
if [[ ! -f "$STATE_FILE" ]]; then
  # Use defaults
  ENABLED=true
  MODE=standard
else
  # Read from file
  # ...
fi
```

If the file is present, the `else` branch reads from it instead. Supplying sensible defaults this way is a best practice recommended by the plugin-settings skill of the plugin-dev plugin in anthropics/claude-plugins-official.